**Compatible ranges without a tagged release to match**

Plugins installed in Claude Code can agree on a range for a shared dependency, such as `^2.0` from one and `>=2.1` from another, while the dependency's repository has no git tag inside that overlap. The candidate for an update then becomes the copy that the marketplace currently offers. Its `version` is compared with the range of each installed plugin, and missing even one range means the update doesn't happen. Claude Code's plugin auto-update follows this fallback rule.